**Q: Brandfetch plugin for Claude: the brand coverage is in the tens of millions, correct?**

Yes, going by the plugin's Claude marketplace listing, which says the plugin is "Backed by Brandfetch's index of 50M+ brands." That means more than 50 million brands. The figure is the listing's own claim, and it describes the size of the index belonging to Brandfetch. This index stands behind the plugin's job of pulling a brand's identity, meaning its logos, colors, fonts, and voice, into a conversation so that Claude can produce on-brand decks, emails, and assets.